**The host is allowed, but the database client still can't connect**

Yelena, a database administrator, added her database server's host as an allowed domain so Claude could query it from a Slack channel. Claude's attempt with the database's own client failed anyway, and so did an SSH connection to the same machine.

The obstacle is the protocol. In Claude Tag, Agent Proxy is the network boundary between Claude's sandbox and everything else, and it carries HTTP and HTTPS only. A protocol that isn't HTTP, such as SSH or a database's native wire protocol, can't cross the proxy even to an allowed host.

Adjusting domain entries won't change that result. Yelena needs Claude to reach the data over HTTP or HTTPS, for example through an HTTP API if her system offers one, at a host allowed by a credential's allowed websites, a domain entry, or the environment's network access setting.